Before Claude Code offers fast mode, its higher-speed and higher-cost configuration, on the Anthropic API, it asks `api.anthropic.com` whether the organization has access. Some LLM gateway setups stop that request from being sent at all: setting `CLAUDE_CODE_DISABLE_NONESSENTIAL_TRAFFIC`, or combining a gateway address in `ANTHROPIC_BASE_URL` with a gateway-issued `ANTHROPIC_API_KEY` whose format doesn't match an Anthropic API key. If no past successful check is cached either, running `/fast` produces the message "Fast mode is currently unavailable".